To test an authorization server against real agent-identity JWTs from Claude Managed Agents, a team first submits Anthropic's Request access form (https://claude.com/form/workload-authorization-grants), because the capability is still in beta on the Claude API and is offered by request. The applicable beta header is `managed-agents-2026-04-01`. The IETF draft named draft-carleton-workload-authz-grant is the basis for the token format, and the feature goes by the name workload authorization grants.